`too_many_connectors` has a second cause tied to the `enabled` query parameter of List Connectors (`GET /v1/organizations/connectors`, Claude API). That filter returns only connectors whose owner-controlled on/off switch has the given value. With it in the request, the endpoint returns this HTTP 400 error if the organization has more connector tool restrictions than it can filter by, and a retry will not help. Connectors are remote MCP servers added for members. The Connectors API is in beta, for Claude Enterprise organizations only, and excludes Claude Platform (Claude Console) organizations and those with HIPAA readiness enabled.